**Q: I assume a quick Claude Security plugin scan in Claude Code checks its findings less carefully than a thorough one. True?**

A: Not so. A thorough scan covers more ground, but every finding that a quick scan does report has cleared the same verification bar. The scan sizes itself to its target, so a narrow scope gets a proportionate pass that is verified to the same standard. At the far end of that sizing, a target with nothing in it is not scanned at all, and the run says there is nothing to scan.